Claude Platform on AWS and Amazon Bedrock are the two offerings of Claude on AWS, and they differ in who operates them. Anthropic operates Claude Platform on AWS, whereas Amazon Bedrock is partner-operated. Bedrock's documentation comes in two sets with nearly identical titles: Claude in Amazon Bedrock, labeled `bedrock-mantle`, and Claude on Amazon Bedrock, labeled `bedrock-runtime`. Feature availability varies by platform, so each offering's own page is the place to check features and timing.